**I got back a `tool_use` block with `"command": "view"` from the Claude API. What am I supposed to do with it?**

That block is Claude asking, through the text editor tool (`str_replace_based_edit_tool`), to look at something in your environment. Take the `path` value from the block's `input`. If it points to a file, such as `primes.py`, read the contents; if it points to a directory, such as `src/`, list what is inside. When your tool definition sets `max_characters` (available with `text_editor_20250728` and later), shorten file contents to that length. Then continue the conversation by sending a new message with the `user` role that carries the output in a `tool_result` content block.